**Loaded at the start or loaded on discovery**

When a Claude API request uses tool search, a tool can enter Claude's context at one of two moments: right away, or after Claude finds it by searching. Immediate loading is what happens to any definition with no extra setting. Loading on discovery needs one added field beside `name`, `description` and `input_schema`, as in this definition:

```json
{
  "name": "get_weather",
  "description": "Get current weather for a location",
  "input_schema": {
    "type": "object",
    "properties": { "location": { "type": "string" } },
    "required": ["location"]
  },
  "defer_loading": true
}
```

That field is `defer_loading`, and tool search works with Claude 4.5 and later models.